**`query()` with the `claude_code` preset and CLAUDE.md (TypeScript Claude Agent SDK)**

The `query` function from `@anthropic-ai/claude-agent-sdk` accepts a `systemPrompt` and a `settingSources` list in the same `options` object. Setting `systemPrompt` to the `claude_code` preset supplies the system prompt that the Claude Code CLI uses. Setting `settingSources` to `["project"]` loads the project's CLAUDE.md, the file that holds project context and instructions. The result is iterated with `for await`:

```typescript
import { query } from "@anthropic-ai/claude-agent-sdk";

const messages = [];

for await (const message of query({
  prompt: "Add a new React component for user profiles",
  options: {
    systemPrompt: { type: "preset", preset: "claude_code" },
    settingSources: ["project"]
  }
})) {
  messages.push(message);
}
```